**Is this `openTelemetry` array shaped correctly?**

*Anthropic PHP SDK. I want my own tracer provider and recorded content, and I figured both are trace settings, so I wrote `['traces' => ['tracerProvider' => $tracerProvider, 'contentMode' => 'content']]`.*

One of the two keys is at the wrong depth. `contentMode` does belong under `traces`, but `tracerProvider` is a top-level key of the `openTelemetry` client option:

```php
$client = new Client(
    openTelemetry: ['tracerProvider' => $tracerProvider, 'traces' => ['contentMode' => 'content']],
);
```

The outer `tracerProvider` entry selects the specific OpenTelemetry tracer provider that this client uses. One level down, `contentMode` set to `'content'` makes the client record content. To fix your version, move `tracerProvider` out of the `traces` array so that it sits beside `traces`.